**How do I turn on context editing in the Claude API? Is it GA?**

It is still in beta. Context editing, which clears stale tool results and thinking blocks from a long agent transcript, needs three things on your side. First, make the call through the SDK client's beta namespace, `client.beta.messages.*`. Second, supply the beta `context-management-2025-06-27`. Third, configure what gets cleared through `context_management.edits`, where you name a strategy type: `clear_tool_uses_20250919` for old tool results or `clear_thinking_20251015` for thinking blocks. One mix-up to avoid is the beta name `compact-2026-01-12`, which belongs to compaction, a separate feature that summarizes content.